A contractor building an internal dashboard for a hotel group hard-coded every status code he found for connector setup, and made the parser throw an error on anything else. His reviewer worries that the nightly job will break the first time an unfamiliar code turns up.

The data comes from Claude's Compliance API, `GET /v1/compliance/activities`. The `mcp_server_managed_auth_issuer_registered` activity records an administrator asking an MCP server's authorization server to trust an identity issuer for enterprise managed authorization (auto-connect). Values may be added to its `result_code` field over time, so a closed list will not stay safe.

The fix is a fallback to `outcome`. An unrecognized `result_code` should be treated according to the activity's `outcome`: as accepted under "success", as a refusal under "refused", and as undetermined under "unconfirmed". The dashboard can still display the raw code beside that status.